**One build, many scoring runs**

If an eval of a Claude-powered app generates an artifact a single time and scores that same artifact repeatedly, the scores say nothing about how a fresh build would differ. The randomness of the build step was sampled once and stays in the estimate at full size. This limit applies to reps per prompt, the setting that repeats each eval prompt: a source of variance shrinks only when the repetitions actually draw from it again.